**Q: Do Message Batches API calls get OpenTelemetry spans? I was hoping to expand the API's span and see more detail nested inside.**

They get spans, named `anthropic.messages.batches.<method>`, from both the Anthropic SDK and the Claude API. Kind and parent follow the same rules as `anthropic.messages.create`, with `CLIENT` for the SDK's request span and `SERVER` for the API's.

The tree is shallow, though. Under the SDK span you will find the API span for that same request, and the API span has no children, so there is nothing further to expand beneath it.